Inspecting a payment proposal, retrieving a public signed OCD (OnChainDiligence) receipt and verifying a receipt proof are each handled by one read-only tool: `inspect_payment`, `get_receipt` and `verify_receipt`, in that order. Together these three make up the tool set of the public MCP connector from OnChainDiligence, which appears in the Claude marketplace as infrastructure for autonomous-agent payments.